The `tools` parameter of the Claude Messages API is where web search gets switched on, one request at a time. An entry with a versioned `type` and the name `web_search` gives Claude access to current web content for that call. This Python SDK example uses the basic version, `web_search_20250305`, with Claude Opus 5.6 (`claude-opus-5-6`), and its `max_uses` value of 5 holds the turn to five searches.

```python
client = anthropic.Anthropic()

response = client.messages.create(
    model="claude-opus-5-6",
    max_tokens=4096,
    messages=[{"role": "user", "content": "What's the weather in NYC?"}],
    tools=[{"type": "web_search_20250305", "name": "web_search", "max_uses": 5}],
)
print(response)
```